**Old pods can outlast an MCP tunnel upgrade**

The upgrade that reruns setup on a Helm-installed Claude Enterprise MCP tunnel may leave existing pods in place, even though setup passed with the corrected domain or ID. First wait for any rollout to finish and for `kubectl -n mcp-tunnel get pods -l app.kubernetes.io/component=gateway` to show nothing in the `Terminating` state. Then restart the pods yourself, here for an install named `mcp-tunnel`:

```bash
kubectl -n mcp-tunnel rollout restart deployment/mcp-tunnel
```

On a research preview tunnel, this sequence is valid from release 3.0.0.